Nadia left an agency in March and now freelances on her own Pro subscription. She wants to send follow-up instructions to her laptop's coding session from a café on her phone. Claude Code's Remote Control handles that, yet it reports "Remote Control is disabled by your organization's policy", which puzzles someone with no organization.

On a Pro, Max, or Ultra plan, this message means Claude Code is still signed in under a Team or Enterprise organization from an earlier login, so it checks that organization's Remote Control policy. The exception is an error mentioning `disableRemoteControl`, which points to a settings key. Nadia runs `/status` inside Claude Code to see which plan and organization her sign-in uses. Then she signs in again under her current plan from the shell:

```bash
claude auth logout
claude auth login
```